An effort level that tested well on Claude Opus 4.8 shouldn't be copied into Claude Fable 5.2 requests. Measure again on your own evals with a new effort sweep. For the rest of the move, teams on Claude Opus 4.8 borrow the list written for a neighboring model: the Claude Opus 5 checklist, read with `claude-opus-4-8` standing in as the old model ID.